**Choosing a revision or subfolder for a Git-based marketplace**

When a plugin marketplace sits in a subfolder of its repository, or should track something other than the default branch, Claude Desktop on 3P (third-party deployments) needs one optional field for each case. Both apply only to `github` and `git` entries in `allowedPluginMarketplaces`. The subfolder goes in `path`. A branch, tag or commit SHA goes in `ref`. Certain automatic installs accept only a full commit SHA there, so an empty value or a branch name isn't always enough.

```json
{
  "source": "git",
  "url": "https://git.example.com/tools.git",
  "path": "plugins",
  "ref": "v2"
}
```